**Two SOX Skills Compared: audit-support and sox-testing**

The Finance plugin for Claude has two skills that deal with SOX 404, the Sarbanes-Oxley section on internal controls. Both touch sample selection and testing workpapers, but their descriptions differ in focus.

| | audit-support | sox-testing |
|---|---|---|
| What it does | Supports SOX 404 compliance | Generates SOX deliverables |
| What it covers | Control testing methodology, sample selection, documentation standards | Sample selections, testing workpapers, control assessments |
| When it is used | Generating testing workpapers, selecting audit samples, classifying control deficiencies | Planning quarterly or annual SOX 404 testing, pulling a sample for a control |

The audit-support skill is described in terms of method and standards. Classifying control deficiencies appears among its listed uses.

The sox-testing skill is described in terms of what it generates. It suits a quarterly or annual testing plan, and it can pull a sample for a specific control. The control areas named as examples are revenue, P2P (procure-to-pay), ITGC (IT general controls) and close.

The plugin also offers slash commands. Typing `/sox-testing` creates SOX compliance testing workpapers. It sits alongside `/income-statement`, which generates income statements with period-over-period comparison, and `/variance-analysis`, which breaks variances into drivers with waterfall analysis.

Workpapers and assessments from either skill fall under the plugin's general caution that qualified financial professionals should review all outputs before use in reporting or filings.